This 400 `invalid_request_error` belongs to server-side fallback, the Claude API beta that retries refused requests on another model:

```text
the effective fallback request for '{entry}' is invalid with `fallbacks[].{field}` overridden: {reason}
```

It says that the request, once the `fallbacks` entry's settings are applied, isn't valid for that entry's model. The `{reason}` part explains the problem; change the entry's field as it directs.